**Q: We're comparing AI reviewers for pull requests on my team. Did Money Forward actually test alternatives before it settled on Claude Code for reviews? I had the impression that it did.**

Yes, it did. Anthropic's case study says that Money Forward, the Japanese financial software company, built an internal template based on its style guide to integrate Claude Code into pull request (PR) workflows. It then tested several options side by side, and its teams consistently found Claude Code's reviews to be the most useful. The practical effect came before a person ever looked at the change: developers could fix issues ahead of human review. According to the case study, this raised overall PR quality and made reviewers' jobs significantly easier.